A developer maintaining a tool that drafts release notes has a small helper that reads the Claude API key from the environment and passes it to every file that creates a client. The plumbing is repetitive, and she wonders whether it is needed.

With the Anthropic TypeScript SDK it is not, provided the variable is named `ANTHROPIC_API_KEY`. The client, which is the object that sends requests to the Claude API, can be given the key explicitly:

```typescript
const client = new Anthropic({
  apiKey: process.env["ANTHROPIC_API_KEY"]
});
```

Reading the key from the `ANTHROPIC_API_KEY` environment variable is already the default, so the `apiKey` option can be omitted:

```typescript
const client = new Anthropic();
```

Both forms use the same key. She can delete the helper and make sure `ANTHROPIC_API_KEY` is set wherever the release-notes tool runs.